Separate the interrupt, and postpone the outcome until the calls are answered. Those two habits avoid a 400 in Claude Managed Agents (beta) when a session with async tools has calls to answer. The rejection happens when one request carries a `user.message` event together with either `user.interrupt` or `user.define_outcome`, and the condition that triggers it is the session being at `requires_action`.